**Adding memory to a Bedrock agent: a tool, and an approval decision**

Reading and changing stored memories happens through tool calls on Amazon Bedrock, where Claude Managed Agents is in beta and a memory store never appears as a mounted directory. Those calls include writes and deletes, and they go through unapproved if you configure no permission policy, because the default in that case is `always_allow`. A team that wants to review deletions has to set a policy of its own. The entry to place in the agent's tools is the memory toolset, `memory_toolset_20261030`.